A plant using Claude for Manufacturing can have one standard margin and different margins for particular customers or job types, each written as a fraction of price, such as 0.32. The standard figure goes under `default`, and the exceptions go under `by_customer` and `by_job_type`. Some rules a plant describes will not map onto those three keys; the plugin records these in the plant's own words and adds them to the gaps list instead of bending them to fit. The three-key JSON shape is that of `MFG_MARGIN_RULES`.